Commands in the anthropics/financial-services repository are slash actions that a user triggers explicitly, for example `/comps`, `/earnings` and `/ic-memo`. They are stored per vertical in `plugins/vertical-plugins/<vertical>/commands/`. Managed-agent wrappers are a separate building block of the same repository, intended for headless deployment. A wrapper is made of an `agent.yaml` file, depth-1 subagents and steering examples, and each one lives in `managed-agent-cookbooks/<slug>/`.